# Questions from a rollout: Claude Code managed settings beside the Enterprise Admin Console

Computers that already have Claude Code managed settings can hold values that conflict with the Enterprise Admin Console. These answers cover Claude Code in the terminal.

**We set `forceLoginOrgUUID`. Why does one computer still ignore the console?**
Look for a policy helper in that computer's managed settings. A computer with one ignores the console, whether or not `forceLoginOrgUUID` or `allowedAdminConsoleOrgUUIDs` is set.

**Why does Claude Code refuse the sign-in to our organization?**
Two managed settings cause this. One is `forceLoginGatewayUrl`, which you need to remove. The other is `forceLoginMethod` with the value `console` or `gateway`, neither of which can stay.

**Microsoft Foundry requests are refused, and nobody has signed in yet. What changed?**
This happens when the managed settings hold `ANTHROPIC_FOUNDRY_API_KEY` or `ANTHROPIC_FOUNDRY_AUTH_TOKEN` with neither `ANTHROPIC_FOUNDRY_BASE_URL` nor `ANTHROPIC_FOUNDRY_RESOURCE`. As soon as the computer gets `forceLoginOrgUUID` or `allowedAdminConsoleOrgUUIDs`, Claude Code refuses each request to a Foundry resource outside Claude Desktop's sessions. Set `ANTHROPIC_FOUNDRY_RESOURCE` beside the key. If Microsoft Foundry is the console's provider, copy the resource from the **Connection** page, because any other resource gets each Foundry request refused after a sign-in.

**Our managed settings point at a private endpoint. Why do requests reach the provider's default address?**
The console connection overrides a private provider address in the managed settings, such as a VPC endpoint in `ANTHROPIC_BEDROCK_BASE_URL`. An empty base URL field on the **Connection** page therefore sends requests to the provider's default address. Enter the private address in the provider's field, for example **Bedrock base URL**, and both Claude Code and Claude Desktop use it.